Success criteria and thresholds, set before testing begins, are the yardstick for whether a Claude ticket routing prompt is production ready. Reading the prompt says little about how well it sorts real support tickets. That is hard to know until the prompt has been deployed in a test production setting and evaluated. Prompts often need testing and optimization before they reach production, so the measured performance of the classifier is compared with the criteria and thresholds that were established earlier.